Retiring a non-human identity from a Claude Platform organization's Workload Identity Federation setup can begin with finding its `svac_` ID. A plain Python `for` loop over the SDK's list result shows each service account. Passing the chosen ID to the Admin API's archive operation gives back the object, including `archived_at`. With an `org:admin` token, the two methods on `client.organization.service_accounts` are `list` and `archive`:

```python
client = anthropic.Anthropic()

service_accounts = client.organization.service_accounts.list(limit=20)
for service_account in service_accounts:
    print(service_account.id)

service_account = client.organization.service_accounts.archive(
    "svac_01ABCDEFabcdef0123456789XY"
)
print(service_account.archived_at)
```